**Judging whether a risk detection flag is correct**

Risk detection in Claude Managed Agents flags agents whose sessions contain risky behavior and reports each case as a finding. An administrator's first task is to decide whether the flag is right, because a real problem calls for a fix, while a mistaken flag can be dismissed.

There are two ways in. The email about the flag has a **Review flagged agent** link, and the **Risk detection** page lets the administrator select the risk directly. Either route shows the agent's findings, grouped by session.

Expanding a finding reveals a claim, its support and a recommendation. The claim sits under **What Claude found**, which describes the act. The support sits under **From the transcript**, which shows the evidence. The recommendation sits under **What to do**, which proposes a fix. To test the flag, the administrator compares the first two parts and asks whether the evidence shows the act that was described.

Excerpts are only pieces of a session. When they are too short to settle the question, the administrator opens an excerpt and clicks **Open session**, which makes the whole session available to read.

If the reading shows that the flag was raised in error, the administrator can dismiss it. The control is **Dismiss session**, in the menu (⋯) on that session's row. A dismissal can't be undone, so the reading belongs before the click. If the evidence holds up, the administrator moves on to the fix recommended under **What to do**.